**`mcp_resource_to_file` produces an upload, not a content block**

`mcp_resource_to_file` is the Anthropic Python SDK helper for sending a Model Context Protocol (MCP) resource to Claude as an uploaded file. Its output is a file object meant for the `file` argument of `client.files.upload()`, whereas its sibling `mcp_resource_to_content` builds a block for a message. Both come from `anthropic.lib.tools.mcp`. After the upload, `uploaded.id` contains the file's ID. The snippet uses an `AsyncAnthropic()` client and an initialized `mcp_client` session.

```python
from anthropic.lib.tools.mcp import mcp_resource_to_file

file_resource = await mcp_client.read_resource(uri="file:///path/to/data.json")
uploaded = await client.files.upload(file=mcp_resource_to_file(file_resource))
print(uploaded.id)
```